**Routing text, tool input and thinking in a stream handler**

A handler for Claude Messages API streams may have to send words to the screen, collect tool arguments, and store thinking, all from events that share the name `content_block_delta`. The value of `delta.type` tells them apart. Words for the reply come as `text_delta`. Arguments for a `tool_use` block come as `input_json_delta`. Thinking comes as `thinking_delta`, and the final delta of each `thinking` block has the type `signature_delta`.